**Q: Experienced with backend security, new to agents. My instinct is to give a computer use agent only the access its job needs. Does Anthropic agree, or is blocking the injection all that counts?**

Your instinct matches Anthropic's advice. Its May 2026 article "Best practices for computer and browser use with Claude" recommends scoping the agent's permissions to what the workflow requires. If the workflow doesn't involve file downloads, don't let the agent download files. If it doesn't need to send emails, don't give it access to an email client. Anthropic's reason is that reducing the blast radius of a successful prompt injection, meaning how much harm a hijacked agent can do, is as important as preventing the injection itself. The advice applies whether or not classifiers run on your requests.